At a logistics firm on the Enterprise plan, a desktop engineer gave the dispatch team their own per-user Claude Desktop settings on Windows. They worked until she added one setting for the whole machine, and then the per-user ones stopped having any effect.

This follows from how Claude Desktop reads Windows policy. Administrators on Team or Enterprise plans deploy settings with Group Policy or Intune policies, either machine-wide (HKLM, the recommended level) or per user (HKCU). When both are configured, machine-level settings take priority. While `HKEY_LOCAL_MACHINE\SOFTWARE\Policies\Claude` holds any value, Claude Desktop doesn't read `HKEY_CURRENT_USER\SOFTWARE\Policies\Claude`.

Her single machine-wide value was therefore enough to make the app skip the per-user key. To get the dispatch settings back on those computers, she can set them under `HKEY_LOCAL_MACHINE\SOFTWARE\Policies\Claude` alongside the value already there.